# Test plan for a Ruby service on the thread helper

**Scope.** The service uses the Ruby SDK (2.2.0 or later) and its helper for message threads, a beta Messages API feature that keeps the conversation on the server briefly. Each test creates a helper with `client.beta.messages.thread(...)` and sends turns with `thread.send_message({...})`.

**T1. Abandoned stream.** Stream a turn and simulate a client that disconnects after the first words. Pass condition: our handler closes the stream or reads it to its end, which is what frees the thread, and the next turn goes through.

**T2. Late change of instructions.** Send one turn, wait for the response, then attempt a turn with a new `system` value. Expected: the helper refuses it. Repeat with changed `tools` and expect the same refusal.

**T3. Supported change of instructions.** Exercise both routes: a new thread started from the helper's `params`, and a `fork` that receives `update` before its first turn. Expected: each sends the entire conversation in a create request. A fork keeps `thinking` and `redacted_thinking` blocks, so assert their removal only on the `params` route.

**T4. Errors under defaults.** Stub responses with `thread_fingerprint_mismatch` (a fixed field such as `model` changed) and with `thread_unsupported_request`. Expected: both errors arrive in our application code.

**T5. Fallback setting.** Create the helper with `continue_unthreaded` and stub `thread_unsupported_request` again. Expected: that turn is sent without the `thread` field, and so are all turns after it.

**Reuse.** The PHP SDK (1.2.0 or later) can run the same cases with `$client->beta->messages->thread(...)` and `$thread->send([...])`.